A ski resort's snow-report generator blocks a dozen dangerous command names and still gets surprised: an unlisted utility runs and fills the disk with temporary files.

Two controls for the Claude API's bash tool (`bash_20250124`) address this, both added on top of isolation in a container or virtual machine. The first is checking each command against an allowlist before running it, because a blocklist misses whatever it didn't anticipate. In Python, the permitted set can look like this:

```python
ALLOWED_COMMANDS = {"ls", "cat", "echo", "pwd", "grep", "find", "wc", "head", "tail"}
```

The application refuses any command whose executable is outside the set. Such a check catches obvious mistakes but is not an enforcement boundary, so isolation remains the real control.

The second is resource limits on the shell process, covering CPU, memory and disk, for example with `ulimit`.